Effort support varies among the Claude models that have extended thinking, the deprecated `"enabled"` thinking type on Claude Platform. Claude Mythos Preview, Claude Opus 4.6, and Claude Sonnet 4.6 support effort. Claude Opus 4.5 supports it too, and there it works together with the thinking budget set in `budget_tokens`. Claude Haiku 4.5 does not support effort.